"Production - Customer Chatbot" tells a reader what a Claude Platform workspace is for, and so does "Dev - Internal Tools". Names like these follow the recommended practice of using meaningful names that indicate purpose. A related practice comes even earlier: plan the workspace structure before creating anything, thinking through how billing, access control and usage tracking should work across the organization's workspaces.